**Starting a new MCP tunnels integration**

A team building a new integration around Anthropic's MCP tunnels should obtain a WIF token with the `workspace:manage_tunnels` scope and send `mcp-tunnels-2026-06-22` as the value of the `anthropic-beta` header. That token and header go with `/v1/tunnels` on the Claude API. The Admin API route `GET /v1/organizations/tunnels` also lists tunnels, but it is the wrong starting point for new work, because it is deprecated and due for removal when its migration window ends.